# Design Note: Approvals in a Claude API Cost-Optimization Project

**Context.** A support-ticket agent runs on the Claude API, and the team wants a lower cost per completed task. A lever is any single change that reduces spend. This note records which decisions need sign-off and why.

**Ordering.** Levers are worked in a fixed sequence. Free wins, such as prompt caching, input and output token hygiene, loop hygiene and batch processing, go at the front because they cut the bill and leave output quality intact. Tradeoff levers go at the back because they buy savings with accuracy.

**Gate 1: measurement spend.** Measuring is not free. The baseline run calls the model, and so does the validation pass for every lever, and all of them are billed as real API usage. Two approval patterns are acceptable:

- Each run is approved beforehand, with its expected cost stated.
- One measurement budget covering all the runs is approved once.

**Gate 2: quality loss.** Budgets, effort settings, model choice and multi-model architectures each change what the model can do. A proposal to adopt one must show its measured quality cost, and it ships only after the owner of the workload explicitly accepts that cost. A silent exchange of accuracy for savings is never allowed, even when the savings look large.

**Input to both gates: current prices.** Levers are ranked by savings ceiling, the most that a lever could remove from the bill. Ceilings depend on pricing multipliers, including cache write rates and the batch discount, and those can change. Whoever computes a ceiling confirms the multipliers on the current Pricing page first. Ceilings are planning numbers; the results come from the approved validation runs.